**Getting a second opinion on a Claude Code plan**

A plan written by Claude in Claude Code can be reviewed by a different Claude than the one that wrote it. Engineers on Anthropic's Claude Code team split the roles this way: authoring goes to the first Claude, and a newly started second Claude examines the result. The reviewer is asked to act as a staff engineer.